**FAQ for developers who build the assertion callback**

A self-hosted Claude Managed Agents server that uses the `oauth_exchange` credential supplier calls an HTTP callback, which you write, to get tokens for a model gateway that takes short-lived tokens.

*What arrives at my endpoint?*
The server sends a `POST` with a JSON body. Its top-level fields are `version` (currently `1`), `purpose` (`"inference"`), `session`, `principal`, and `request_id`. The `session` object holds `id`, `agent_id`, and `environment_id`. Write the handler so that it ignores any field it doesn't recognize.

*How does the server authenticate to me?*
You choose the method in `inference.credentials.assertion.auth`. With `type: mtls`, the server presents the client certificate named by `cert_file` and `key_file`. With `auth: { type: bearer_file, token_file: /etc/callback/token }`, it reads a bearer token from that file.

*Who does `principal` describe?*
It describes the caller that created the session. A single sign-on caller appears with its `issuer_url` as `issuer` and its own subject as `subject`. A session created with the server API key carries `{"issuer": "cma", "subject": "server"}`.

*What do I send back?*
Reply with status `200` and an assertion, which is a signed statement and usually a JSON Web Token (JWT):

```json
{ "assertion": "<signed JWT>", "reuse": "session" }
```

The default, `session`, limits the token to the session in the request and suits a token that names one user. The value `deployment` lets sessions share the token. Return it only when the token names your organization and no person.

*Can my callback fetch the access token itself?*
Yes, when the fields of the `exchange` block can't satisfy your OAuth token endpoint. Leave `exchange` out of the settings, obtain the access token in the callback, and return it in `assertion`. The server then sends that value to the gateway.